The effective organization settings endpoint of Anthropic's Compliance API snapshots nothing: a response shows the resolved state at the moment of the read. Two other parts of the API cover neighboring questions. The Activity Feed, where changes to most of these settings surface as events, tells you who changed what and when. Security posture in the Compliance API gives the current results of Anthropic's recommended security controls.